First-party (1P) availability of a Claude API feature says nothing certain about Bedrock, Vertex, Foundry, Claude Platform on AWS, or Claude Models on Google Cloud (Anthropic managed). A cost analysis therefore confirms that the target platform supports each lever, meaning each candidate cost-cutting change, before sizing it. A lever that cannot ship there is dropped from the ranking and listed under "skipped" together with its availability reason.